A freelance developer building a question-answering tool for a museum has two parallel Python lists: pieces of the exhibition catalog, and a numerical vector for each piece. She needs to load both into something searchable without losing track of which vector belongs to which passage.

Step three of the retrieval-augmented generation (RAG) flow in the Claude Academy course "Claude with Google Cloud's Vertex AI" shows the pattern. It creates a vector store from the course's custom `VectorIndex` class and adds every embedding (the vector representing a chunk's meaning) together with its original text:

```python
store = VectorIndex()

for embedding, chunk in zip(embeddings, chunks):
    store.add_vector(embedding, {"content": chunk})
```

Python's `zip` pairs each embedding with its chunk. The `add_vector` call takes the embedding first and then a dictionary holding the passage under the `"content"` key, so a later search can hand back readable catalog text.